**What's a "render site" in Claude Code mods, and how does my code get to put something there?**

A render site is any place in the Claude Code interface where a mod is able to draw. A pane is one, the band above the prompt is another, and so is the spinner.

Your code supplies content through an event named `ui.render`. Whenever Claude Code is about to draw a render site, it fires that event, and your mod's hook for it returns what should appear there. This JavaScript hook fills one pane with a line of text:

```javascript
export function register(on) {
  on('ui.render', { component: 'Pane' }, async ($, e, next) => {
    if (e.requestId !== 'hello-tabs') return next(e)
    const { Box, Text } = $.ui.resolve(e)
    return Box({ children: [Text({ children: ['Hello'] })] })
  })
}
```